A corporate trainer presents slides in Zoom while a colleague's app captures the session. The app gets the cameras, but none of the slides, even though they are plainly on display.

Screen share is separate from video in Zoom RTMS. The troubleshooting guide in the partner-built Zoom Plugin for Claude (GitHub repository anthropics/knowledge-work-plugins) gives this as the cause when an app receives no screen share data while sharing is active. Requesting VIDEO (2) alone does not bring it in. The fix is to include DESKSHARE (4) in `media_type`, the handshake bitmask that selects media:

```javascript
media_type: 4   // Just screen share
media_type: 5   // Audio + screen share
media_type: 32  // All media
```

For the slides together with the trainer's voice, `5` fits. To get all media, the colleague sets `32`.